**The `advanced.md` to `details.md` chain**

The chain from `SKILL.md` to `advanced.md` to `details.md` is Anthropic's example of an Agent Skill whose references go too deep. `SKILL.md`, the Skill's main instruction file, points to a second file, which points to a third, and only the third holds the real information. The recommended alternative keeps basic usage instructions in `SKILL.md` and links `advanced.md`, `reference.md` and `examples.md` directly from there.

```markdown
# SKILL.md
See [advanced.md](advanced.md)...

# advanced.md
See [details.md](details.md)...

# details.md
Here's the actual information...
```